**Real content buried two links down**

Consider an Agent Skill in which the useful material appears only after Claude follows two links:

```markdown
# SKILL.md
See [advanced.md](advanced.md)...

# advanced.md
See [details.md](details.md)...

# details.md
Here's the actual information...
```

Anthropic marks this structure as too deep, since Claude might preview `details.md` rather than read all of it. The recommended alternative puts everyday usage in `SKILL.md` (the Skill's main instruction file) and labels one direct link per extra topic: "Advanced features" to `advanced.md`, "API reference" to `reference.md` and "Examples" to `examples.md`. That arrangement is the one-level-deep layout.